**Can a release run skip setting the served version when it promotes nothing?**

*My pipeline uses the Claude Enterprise Plugins API. If a build fails its scan, I assume there's no reason to resend the version that's already live.*

Send it anyway. Every run should call `POST /v1/organizations/plugins/{plugin_id}` with `served_version_id` set to the version you want members on, even if it is already served. Each successful request sets the pin (which keeps members on a chosen version) through the API again and cancels any wait.

Where the ID comes from matters too. Have the pipeline record each version ID it sets, and reuse that record on runs that promote nothing. Avoid copying the plugin's current `served_version_id`, since it might name a version that someone saved in claude.ai.